A reviewer notices that the hardest case in the eval still passes after Claude's effort was lowered to save money, and proposes approving the change on that basis. A colleague points to a different case that now fails and wants to revert. Both arguments are unsound in a cost-reduction search, because which cases fail at lowered effort shifts from one run to another. Only aggregate results over several runs can support the call. The error that both people made is called a per-case read.